Tribe AI's shared knowledge system is, in CTO Pooja Brown's description, "essentially a Git-based brain." It records the decisions that engineers make, so that someone joining a project can plug into that context without depending on more meetings or handoffs. Brown said in Anthropic's case study on the company that new engineers know exactly what they need to be doing by day three.